**For a 500 from the Claude API, I just retry until it works, right?**

Not unconditionally. A 500 `api_error` is an unexpected failure inside Anthropic's systems, and the response can tell you whether another attempt is appropriate. When its `x-should-retry` header is `false`, don't retry. The SDK obeys that header automatically. If you call the API without the SDK, follow it in your own code, and add backoff and a retry limit.

Should the error persist, contact support and include the request ID, which the error body provides in `request_id`. Check the error type as well: a 500 can carry `timeout_error` in place of `api_error`, which indicates a timeout.